**Before I add Ampolletta: am I right that Anthropic has confirmed who its developer is?**

Yes. In the Claude marketplace, the Ampolletta plugin, made by GLP Labs, shows Verified as its developer tier. The marketplace explains the label this way: "Verified plugins come from developers whose identity Anthropic has verified." For Ampolletta, which is listed under Claude settings as a way to keep Claude's usage limits in view, this means that Anthropic has verified the identity of GLP Labs. As defined, the tier is a statement about who the developer is.